**Q: Our LLM gateway uses its own model names. If I override the names in Claude Code, can I drop the default Claude IDs from the routing table?**

Keep them. Some background sub-calls in Claude Code request a built-in model ID regardless of your override, so the gateway should route both the override names and the built-in IDs that Claude Code requests when no override is set.

Two variables set the overrides. `ANTHROPIC_MODEL` is the name requested for the main session, and `ANTHROPIC_DEFAULT_HAIKU_MODEL` is the name requested for background traffic. Use them when the names your gateway routes don't match Claude Code's defaults, or when you send background functionality to a different model.